Divisions in the Zoom Users API have three paths, as listed by the partner-built Zoom plugin in Anthropic's knowledge-work-plugins repository. They are listed and created at `/divisions`, and one division is read, updated or deleted at `/divisions/{divisionId}`. On the third path, GET lists division members and POST assigns a division; the operation IDs for those two are shown below.

```
GET, POST           /divisions
GET, PATCH, DELETE  /divisions/{divisionId}
GET                 /divisions/{divisionId}/users  listDivisionMembers
POST                /divisions/{divisionId}/users  assigndivisionMember
```